There is no standalone catalog of every file in a Claude Enterprise organization's chats that the Compliance API can return. Downloads work by ID, so an export first collects IDs: from chat messages, which carry them in `files`, `generated_files`, and `artifacts`, and from the project attachments endpoint for uploads made to a project. Only some artifacts, Claude Docs documents among them, can be enumerated without that step, through List code artifacts.